**Do I have to build a lookup table linking Claude's violation ids back to my comments when I moderate them in one prompt?**

No, your original list already does that job. In Anthropic's Python pattern for batch content moderation, several messages go to `claude-haiku-4-5-20251001` in a single prompt, and each one is tagged with its position from `enumerate(messages)`:

```python
messages_str = "\n".join(
    [f"<message id={idx}>{msg}</message>" for idx, msg in enumerate(messages)]
)
```

The prompt asks for a `"violations"` array in which every entry's `id` identifies the flagged message, and that `id` corresponds to the message's position in the batch. If you submitted a list named `user_comments`, a plain index retrieves the text for any entry `violation`:

```python
user_comments[violation["id"]]
```